**Checking a Claude Tag Bundle's GitHub access from a shell**

Someone who wants to check from a terminal which GitHub repositories a Claude Tag Bundle grants Claude can set two shell variables, `BUNDLE_ID` for the Bundle's `capp_` identifier and `ANTHROPIC_API_KEY` for the API key, and then run:

```bash
curl https://api.anthropic.com/v1/organizations/claude_tag/bundles/$BUNDLE_ID/repositories \
    -H 'anthropic-version: 2026-10-21' \
    -H 'anthropic-beta: experimental-claude-tag-2026-10-21' \
    -H "Authorization: Bearer $ANTHROPIC_API_KEY"
```

The command sends a GET request with a version header, a beta header and bearer authorization. It reaches the Claude API's beta endpoint named Get Bundle Repositories.